Sunita, an operations engineer, wants Claude to help investigate a failing nightly job by listing directories, reading logs and running a series of commands one after another. So far she has been copying suggested commands into her terminal and pasting the output back by hand.

The bash tool on Claude Platform gives Claude a persistent bash shell for executing commands. It is a client tool: Anthropic publishes the schema and trains Claude on it, so Sunita does not define one. The shell itself, however, is run by her application and not by Anthropic. That separates bash from the code execution server tool, where Claude's Python runs in a sandbox on Anthropic's infrastructure. Choosing bash means that her own code starts the shell and carries out the commands that Claude asks for.